**Some servers may need an update** is the title of a window that Claude Desktop can show when it is connected to Claude for Government. The app can also display a notice that says "Claude may stop connecting to some older servers". Both are an advance warning. IT administrators who see either one should follow the Claude for Government guidance titled Notice about older servers.